**Decision guide: adopting the Claude code execution tool**

The code execution tool gives Claude a sandbox for running Bash commands and handling files. Four questions settle whether and how to add it to a project.

**Is it offered where you run Claude?** The tool is available through the Messages API on four platforms: the Claude API, Claude Platform on AWS, Claude Models on Google Cloud (Anthropic managed) and Microsoft Foundry (hosted on Anthropic). On these platforms it is available on every model.

**Which version should a request name?** The newest is `code_execution_20260521`. Two earlier versions, `code_execution_20250825` and `code_execution_20260120`, are also current. Claude Haiku 4.5 is a special case: programmatic tool calling and REPL state persistence aren't available on it, so the newer versions behave like `code_execution_20250825` on that model.

**What happens to the data?** Execution takes place in server-side containers. All data handled in a container, whether an uploaded file, an execution artifact or an output, is kept for as long as 30 days.

**Which data handling arrangements cover it?** Neither zero data retention nor HIPAA eligibility extends to this tool. The status applies to `/v1/messages` calls made with the `code_execution` tool.

| Question | Answer |
| --- | --- |
| Endpoint | `/v1/messages` |
| Latest type | `code_execution_20260521` |
| Container retention | Up to 30 days |
| Zero data retention | Not eligible |
| HIPAA | Not eligible |

Availability and eligibility are separate checks. A platform and model that support the tool do not change its retention status.